**A workflow run in my Claude Managed Agents session never seemed to begin. I'm only listening for `workflow_run.status_*`. What am I missing?**

Add `workflow_run.error`. Through it the server reports either an error of a run or a start that it refused, and your `status_` filter excludes it. The complete family has seven types:

- `workflow_run.created`: a run was created.
- `workflow_run.status_running` and `workflow_run.status_idle`: the run is running or idle.
- `workflow_run.status_ended`: the run ended; this event carries `result`.
- `workflow_run.phase_started` and `workflow_run.phase_ended`: one of the run's phases started or ended.
- `workflow_run.error`: a run error or a refused start.

Filtering on the `workflow_run.` prefix catches all seven, including the creation and phase events you are currently dropping.